**Risk register: enabling Continue with Claude for a connector listing**

Scope: sign-up from your connector, in which Claude shows a dialog box offering **Continue with Claude** to people who add the connector. The dialog box is off for a listing until the developer asks Anthropic to enable it, and Anthropic reviews the connector beforehand.

| Risk | Why it exists | Mitigation |
| --- | --- | --- |
| The integration changes under us | The feature belongs to Signing in with Claude, a prerelease Beta Service. Endpoints, parameters and behavior can change, and it might not be suitable for production use. | Accept the beta conditions explicitly before launch. |
| Real users meet an untested flow | Once Anthropic turns the dialog box on, it can't be restricted to testers. | Use the connector's test page on claude.ai first. It displays the dialog box at each click of **Connect** or **Test again**. |
| Testers hold back for fear of triggering a review | A misunderstanding. | Tell them that the test page doesn't start a review. |
| Someone resubmits an approved connector | In the Claude Console, the **Sign-up with Claude** column reads **Test link only** whenever the dialog box is confined to the test page. That includes an approved connector whose dialog box Anthropic hasn't enabled yet. | Don't submit it again. Ask Anthropic support whether it was approved. |
| Launch goes unchecked | After the status turns **Live**, the dialog box takes up to about 2 hours to reach users. | Assign a person to test from the listing as soon as the dialog box appears. |
| Rollback is slow | Turning the dialog box off means contacting Anthropic support, and the change also takes about 2 hours. | Plan for that delay instead of an instant switch. |